**Q: I want to set the Zoom for Government endpoints by hand in the Meeting SDK for Web. What exactly goes where for each view?**

The `zoom-meeting-sdk-web` skill, part of the partner-built Zoom plugin in anthropics/knowledge-work-plugins, shows both cases. Each view passes `webEndpoint: 'www.zoomgov.com'` at init, and they differ in how the library location is set. Client View, the full-page option, calls `ZoomMtg.setZoomJSLib` and then passes the endpoint to `ZoomMtg.init`:

```javascript
ZoomMtg.setZoomJSLib('https://source.zoomgov.com/{VERSION}/lib', '/av');
ZoomMtg.init({
  webEndpoint: 'www.zoomgov.com',
  ...
});
```

Component View, the embeddable option, puts both settings into `client.init` and uses `assetPath` for the AV libraries. Its path ends in `/lib/av`:

```javascript
await client.init({
  webEndpoint: 'www.zoomgov.com',
  assetPath: 'https://source.zoomgov.com/{VERSION}/lib/av',
  ...
});
```